To keep human accountability central for code that Claude reviews and merges, each approval is recorded with the signals and reasoning that produced it, and people check a sample weighted by risk. Some codebases as a whole stay under strict human approval. Which parts get automated is a deliberate choice based on risk tiers. This is Anthropic's practice as described in "How Anthropic secures its AI-native software development lifecycle" by Deputy CISO Jason Clinton, who states that agents are not merging to production unchecked.